**Editing pass: four corrections to an internal wiki entry on Claude fast mode**

An engineer drafted a summary of fast mode, the option that runs supported Claude models at up to 2.5x higher output tokens per second for a premium price. The editor changed four sentences.

**Draft:** "Fast mode is a Claude API feature only."
**Corrected:** The Messages API has fast mode on the Claude API, on Claude Models on Google Cloud in both its Anthropic managed and Google managed forms, and on Microsoft Foundry whether hosted on Azure or on Anthropic. The supported models differ on each of the five.

**Draft:** "The Claude API supports all five fast mode models."
**Corrected:** Its Messages API supports four. Claude Fable 5.2, Claude Mythos 5.2 and Claude Opus 5.5 are available, and Claude Opus 5 is in research preview. Claude Opus 5.6 is absent from fast mode on the Claude API.

**Draft:** "Turning on fast mode switches off zero data retention."
**Corrected:** Zero data retention (ZDR) applies regardless of the speed setting. A fast request uses the same Messages API endpoint with faster inference, so sending `speed: "fast"` to `/v1/messages` does not change whether ZDR applies. Fast mode is ZDR eligible, and restrictions apply to Covered Models.

**Draft:** "Fast mode has no HIPAA status."
**Corrected:** Its HIPAA status is eligible. The ZDR status is also eligible and carries the Covered Models restrictions. One endpoint is named as applicable for this data handling: `/v1/messages` with `speed: "fast"`.

The editor also added a note asking authors to name the platform whenever they say that a model supports fast mode.